**Seeing every batch in a Workspace, newest first**

When someone needs an overview of all the Message Batches that exist in a Workspace, the Claude API's beta Message Batches API provides a listing operation. Newer batches appear ahead of older ones, because the results start with the most recently created. This operation, titled "List Message Batches," is a GET request to the batches path with no batch ID:

```
GET /v1/messages/batches
```